A hotel chain's front-desk assistant, written in Go, has three items on this sprint's list. A misbehaving Claude call needs investigating, some shared logic should run around each request, and the team wants its own HTTP client used in place of the built-in one.

The `option` package of the Anthropic Go SDK has a request option for each:

- `option.WithDebugLog(nil)` might help while debugging the troublesome call.
- `option.WithMiddleware` adds request middleware, the place for the shared logic.
- `option.WithHTTPClient` replaces the default `http.Client`.

Request options can be supplied to the client or to a single request. This example sets two of them on the client:

```go
client := anthropic.NewClient(
	option.WithDebugLog(nil),
	option.WithHTTPClient(&http.Client{}),
)
```